Mei built an internal service that drives Claude Code in SDK mode. Its container sometimes restarts while Claude is halfway through a task, so she wrote extra code that stores the last prompt and sends it again after each restart.

That bookkeeping can be replaced with one environment variable. When `CLAUDE_CODE_RESUME_INTERRUPTED_TURN` is set to `1`, Claude Code resumes automatically if the previous session ended mid-turn. It is used in SDK mode precisely so that the model continues without the SDK having to re-send the prompt.

```bash
export CLAUDE_CODE_RESUME_INTERRUPTED_TURN=1
```

If Mei later wants her service to decide for itself when an interrupted task goes on, she turns the behavior off in SDK mode by unsetting the variable or setting it to `0`.